`scope_id` takes a Claude Managed Agents (beta) session ID and filters a Files API listing to that session. The filter requires the `managed-agents-2026-04-01` beta header. `client.beta.files` does not add that header itself, so the call passes it through `betas`. The parameter is typed in `@anthropic-ai/sdk` >= 0.88.0 and in Python `anthropic` >= 0.92.0; older versions do not type it. In TypeScript:

```ts
const files = client.beta.files.list({
  scope_id: session.id,
  betas: ["managed-agents-2026-04-01"],
});
```